**`order_by` and `order` on Get Token Usage By Dimension**

`order_by` picks the row order for the Claude API's beta endpoint `GET /v1/organizations/analytics/usage`. It accepts five values: `output_tokens`, `requests`, `time`, `total_tokens` and `uncached_input_tokens`. The default is `total_tokens`. Its companion parameter, `order`, sets the sort direction to `asc` or `desc` and defaults to `desc`. That direction applies to the chosen metric, or to the time buckets when `order_by` is `time` and `time_bucket_width` is set.

```
GET /v1/organizations/analytics/usage?starting_at=2026-03-01T00:00:00Z&group_by[]=model&order_by=requests&order=asc
```